**Q: What does the data-consolidate skill in Claude for Manufacturing actually do?**

It builds one working dataset out of a plant's scheduled exports and its connector data. The skill is part of Anthropic's Claude for Manufacturing plugin, found in the anthropics/claude-plugins-official GitHub repository.

Three groups of data go in. From the ERP (the enterprise resource planning system, NetSuite or Infor M3) it takes items, sales orders, production work orders, purchase orders, inventory, routings and closed-job operation actuals. From the CMMS (the computerized maintenance management system) it takes assets and maintenance work orders. From the Microsoft 365 export folder it takes the files that the MES (manufacturing execution system), historian, quality system and planning tool drop there.

The plugin's README marks it as a reference implementation that is not actively maintained and is provided AS IS.